# Troubleshooting: "Can't switch to the default model" in Claude Code

**Symptom.** You chose the Default model, either from the Default row of the `/model` picker or by typing `/model default`, and Claude Code refused. The session stays on the model it was already using.

```text
Can't switch to the default model: your organization's managed settings block it (claude-opus-4-6) in "deniedModels", and none of the models they allow can be used as the default instead. Ask your administrator to update "deniedModels" or "availableModels".
```

**Cause.** The Default option resolves to a specific model, and the refusal comes from managed settings, the configuration your organization's administrator controls. Read the text after the colon to learn which of three conditions applies.

| Wording after the colon | Meaning | Fix |
| :- | :- | :- |
| `your organization's managed settings block it ... in "deniedModels"` | A managed deny list blocks the model that Default resolves to | Run `/model` and pick an allowed model by name, or ask the administrator to update `deniedModels` or `availableModels` |
| `your organization allows only the models listed in "availableModels"` | A managed `availableModels` allowlist, with `availableModelsMatch` set to `"exact"`, omits the model that Default resolves to | Run `/model` and pick an allowed model by name, or ask the administrator to update the setting |
| `Claude Code couldn't read your organization's managed settings to check which models they allow` | The managed settings were unreadable, so Claude Code declined to apply the switch unchecked | Restart Claude Code; if the message returns, ask the administrator to check the managed settings |

**Related case.** This error appears in a session that is already running. A session that fails to start under these managed settings shows a `Claude Code can't start` message instead, which is a different error called "Managed settings block the default model".